**Q: I want my Claude Managed Agents agent to read only our site. If I allow `example.com` for the web tools, its subdomains are included too, right?**

A: Yes. Domain entries are plain hostnames, and they cover subdomains. The restriction goes in the `configs` of the built-in toolset, with one entry for `web_search` and another for `web_fetch`. Each entry takes either `allowed_domains` or `blocked_domains`. The API reference in Anthropic's launch-your-agent skill shows this pattern for limiting what the web tools can reach:

```json
{"type": "agent_toolset_20260401",
 "configs": [{"type": "web_search", "name": "web_search", "allowed_domains": ["example.com"]},
             {"type": "web_fetch",  "name": "web_fetch",  "allowed_domains": ["example.com"]}]}
```